**Response language in Claude applications**

Response language is the language in which Claude writes its reply. Left without instructions, Claude infers it from the conversation. For production applications, Anthropic recommends stating the target language explicitly instead of depending on that inference. The instruction works most reliably in the system prompt, because there it remains stable over all turns of the conversation.